**Q:** I ran a cleaned prompt for my Claude app and the bill came in higher than baseline. How much can I claim from a result like that?

**A:** Compare it with both your prediction and your noise. In one measured experiment, the cleaned cell (one tested configuration) had a point prediction of a cost cut of about 32%, with 80% cost intervals registered in advance. Both cleanup cells landed above the ceilings of those intervals. Later repeats of the incumbent, the existing configuration left unchanged, showed a cost spread that contained both results. So "the cleanup cost more" was within noise, while "the cleanup missed its pre-registered cost interval entirely" was solid. Measure your own identical-config spread before saying the edit raised costs.